**Most of our agent runs are cheap, but every so often one gets wildly expensive. How do I contain those outliers?**

For Claude agent loops where a handful of runs account for very high cost, put two limits in place. The first is a session budget in Claude Managed Agents. Watch the unit when you set it: the amount is expressed in cents, so "500" means $5. The second is a workspace spend limit, which serves as the backstop behind all of Claude Platform's cost levers.

Keep in mind that a session budget belongs to the tradeoff levers, the ones that exchange cost for intelligence, rather than to the free wins such as prompt caching that leave quality untouched.